**Briefing: the conventions and details taught by Netlify Skills**

*Subject.* Netlify Skills is a plugin for Claude Code. Its marketplace listing describes it as a bundle of 12 skill references, called factual and up to date, that span the full Netlify ecosystem. This briefing summarizes the practices that those references emphasize.

*Function style.* The plugin emphasizes v2 functions as the current Netlify convention. It teaches the modern function syntax, an asynchronous default export with two parameters:

```js
export default async (req, context)
```

*Environment variables.* The convention that the plugin emphasizes for reading them is this call:

```js
Netlify.env.get()
```

*Frameworks.* The plugin also emphasizes framework-aware adapters, and four frameworks are named: Vite, Astro, Next.js and TanStack.

*Other practical details.* Beyond these conventions, the skills go into the working details of several features:

- Drizzle ORM setup for Netlify DB, which is Netlify's managed Postgres
- Middleware written as edge functions, using the Deno runtime
- Cache control on the CDN (content delivery network)
- URLs for image transformations
- Configuration in the `netlify.toml` file
- Deployment workflows

*In short.* A developer using Claude Code with Netlify Skills has references available that favor three current conventions, namely v2 functions, `Netlify.env.get()` and framework-aware adapters, together with setup-level detail on the database, edge middleware, caching, images, configuration and deployment.